A pull request for an accounting product's onboarding chatbot claims that old turns are now reused. The reviewer wants evidence from an actual response before approving it.

The evidence is in the `usage` object that the Claude Messages API returns. With prompt caching set up for multi-turn chat (a `cache_control` marker on the final block of the final message each turn), print it with the Python SDK, where `response` is the result of `client.messages.create(...)`:

```python
print(response.usage.model_dump_json())
```

On a follow-up sent within 5 minutes, three fields should line up this way:

- `cache_read_input_tokens` covers the conversation up to the previous turn.
- `cache_creation_input_tokens` covers the new assistant and user turns.
- `input_tokens` is minimal.

A very first request has no cache hit and shows 0 reads, so the reviewer should run at least two turns and check the second one.